"Maximizing Value from Claude Code", an on-demand webinar from Anthropic, treats model choice and effort level as two separate dials in Claude Code and offers a simple heuristic for each. When the model didn't know enough, the fix is a larger model. When the model didn't try hard enough, the fix is a higher effort level. Each kind of shortfall points to its own dial.